**`code_execution_20250825` is a valid partner for Agent Skills**

`code_execution_20250825` is a version of the Claude API code execution tool, and Agent Skills work with it just as they work with `code_execution_20260521`. Skills require code execution, and any current version of the tool satisfies that requirement. The version is selected through the `type` field of the entry in `tools`, shown here in Python:

```python
tools=[{"type": "code_execution_20250825", "name": "code_execution"}]
```

When moving to a different version, take the tool `type` from the list on the code execution tool page.